Should a batch count as failed when one helper of twenty crashes? A developer whose agent inspects CAD export files marks the whole tool call as an error, although nineteen good reports came back.

Anthropic's orchestration mode example (Claude API, Python SDK, `claude-opus-5-6`) is narrower. `run_workflow(model, raw_subtasks)`, which runs subtasks as parallel subagents, returns `is_error` true only when normalizing the input leaves nothing usable:

```python
if not subtasks:
    return "Workflow error: no usable subtasks were provided.", True

def run_one(prompt: str) -> str:
    try:
        return journaled(prompt, lambda: run_subagent(model, prompt))
    except Exception as error:
        return f"(subagent failed: {type(error).__name__}: {error})"
```

A crashed subagent turns into a `(subagent failed: <type>: <error>)` string beside the other results. Subtasks beyond `MAX_TOTAL_SUBTASKS` are reported in a note at the top. Both cases end with `return joined, False`, so the orchestrating model receives a normal result. Fan-out multiplies token usage.